**We run Claude Code through Amazon Bedrock, and I heard plan mode changes in 2027. Does that affect us, and who else?**

It can. From February 16, 2027, in Claude Code v2.1.348 or later, permission prompts can replace the review that the auto mode classifier (the model that checks actions in your place) performs during plan mode. Three kinds of session are in scope:

* Those on a cloud provider such as Amazon Bedrock, or on a Claude apps gateway
* Those where feature-flag fetching is turned off by an environment variable set outside the repository's settings files
* VS Code extension sessions where VS Code's telemetry setting is off

There are exemptions, such as entering plan mode directly from auto mode.